`multiagent.type` on a Claude Managed Agents (beta) agent can be `coordinator` or `multiagent_20261001`, and the API accepts either. Under both types the agent can delegate to subagents that the developer lists and can consult an advisor model for guidance. The `coordinator` type is narrower in two ways: the agent can't start workflow runs, which are programs that run many agents in the background, and it can't define subagents itself. On Amazon Bedrock, only `coordinator` is accepted and advisor models aren't available.